**I had web search turned off and a stricter permission policy set. After I updated the session's tools and listed the toolset by type alone, web search worked again. I assumed settings I didn't mention would carry over?**

They don't carry over. With Claude Managed Agents (beta), the `agent.tools` array passed to `sessions.update()` replaces the old one completely, nested settings included. Leave them out and the permission policy reverts to `always_allow`, and the web tools come back on.

Keep the toolset's `default_config` and `configs` in the new array, along with the `permission_policy` of each custom tool. A toolset entry that retains its settings looks like this in Python:

```python
{
    "type": "agent_toolset_20260401",
    "default_config": {"permission_policy": {"type": "auto"}},
    "configs": [
        {"name": "web_fetch", "enabled": False},
        {"name": "web_search", "enabled": False},
    ],
}
```

Fetching the session first and editing its current array preserves these values.